# Worked example: which `model` value does Claude Code use?

A developer has set the `model` key in two places: the user file `~/.claude/settings.json` and the team's `.claude/settings.json`. Claude Code resolves a repeated key by taking the highest level that sets it. Managed settings rank first, followed by the command line, project local (`.claude/settings.local.json`), shared project, and finally user.

**Case 1: only those two files.** Shared project outranks user, so the team's value applies.

**Case 2: a one-session override.**

```bash
claude --settings '{"model": "claude-opus-5-5"}'
```

JSON given to `--settings` sits above all three personal and project files, so this session starts on `claude-opus-5-5`. Nothing is saved.

**Case 3: the organization manages `model`.** Managed settings arrive through a `managed-settings.json` file, an MDM policy, or server-managed settings. Neither the developer's files nor `--settings` can override a managed key, so the command in case 2 loses. Two exceptions exist: a flag such as `--model` can change some managed keys for one session, and for a few security-sensitive keys a stricter value from a lower level is honored over the managed one.

**Case 4: a shell variable, with the files from case 1.** Environment variables are not ranked among the levels, and each variable-and-key pair has its own rule. With `ANTHROPIC_MODEL` exported, the variable applies over the `model` key from any file. With `ANTHROPIC_DEFAULT_MODEL` exported, the variable has no effect here, because it applies only when no file sets `model`.

An `env` block written inside a settings file is a different thing from an exported variable. It is a regular key and obeys the five levels.